**Which Slack notes are shared and which stay in one channel**

Notes that Claude saves in one public Slack channel are not recalled in a different public channel, because every channel holds a separate set. Workspace notes are the ones that remain shared. This per-channel arrangement replaced the earlier cross-channel recall, and the Claude Code 2.1.268 changelog lists it as a change to memory in Claude Tag.